**User and assistant messages cannot expire themselves**

Only system messages can be scoped to a single turn in the Claude Messages API. Attach the setting to a `user` or `assistant` message and validation fails with "clear_at is only permitted on role 'system' messages". The choice of timing is equally narrow: any value other than the two accepted ones returns "Input should be 'next_user_message' or 'never'". A valid message looks like this:

```json
{ "role": "system", "clear_at": "next_user_message", "content": "The shell exited with status 137." }
```

The field being checked is `clear_at`, which requires the beta header `mid-conversation-system-clear-at-2026-08-21`.